Right beneath the assistant message that created it is where a generated file shows up in the full hill-climbing report viewer of the claude-api skill. To get it there, the eval runner first stores the file inside the directory of the variant being scored, then points to it with a path measured from the flow root. That pointer sits on the producing turn in the case's trace file, the verbatim record of the Claude app's conversation:

```json
{"role":"assistant","content":"...","attachments":[{"kind":"html","ref":"v2/out/case_3.html"}]}
```

The turn-level `attachments` list is the slot for output artifacts.